Logs from a smart-home lighting controller show Claude calling the dimmer tool with no room and no brightness, just a pair of braces. The developer logs each call at the first event that mentions it and suspects a bug.

That first event is `content_block_start`, and in a Claude API stream a `tool_use` block opens there with `input: {}`. The empty object is a placeholder whose job is to mark the block's slot in the content array. The room and brightness come afterward, in `input_json_delta` events that each carry a `partial_json` string fragment.

An object at the start followed by strings is deliberate design: the strings build the real value. The controller should concatenate them and parse at `content_block_stop`, guarding the parse, since fine-grained tool streaming (`eager_input_streaming`) can produce invalid JSON. The same sequence applies to standard tool-use streaming.